The recommendation section closes the default Privacy Impact Assessment template in the pia-generation skill, which belongs to the privacy-legal plugin in Anthropic's claude-for-legal repository. It offers four outcomes: APPROVED, APPROVED WITH CONDITIONS, CHANGES REQUIRED and NOT APPROVED. Any conditions appear as a checklist of specific things that have to happen before launch, and the section ends with a sign-off giving a name and date.